**I've been chatting with Claude for a while and would like it to remember my work. How do I turn that on, and how can I tell it's doing anything?**

Enable memory in Settings in the Claude app. During the initial set-up, you can let Claude generate memory from your past chats, so your earlier conversations contribute from the start. Then test it with a question. Anthropic's suggested example is "what were we working on last week?" The reply shows what Claude remembers across your existing chats and your connected tools.